At a game studio, artists and engineers keep choosing the wrong option when Claude Code asks how they want to log in. Tomás, the systems administrator, wants everyone to land directly on the studio's cloud gateway sign-in.

Two Claude Code settings do this. If either `forceLoginGatewayUrl` or `forceLoginMethod: "gateway"` is set in a managed source on the machine, such as `managed-settings.json`, the `/login` command opens on the Cloud gateway screen and shows no login-method picker. Tomás should set both keys so that the screen also connects:

```json
{
  "forceLoginMethod": "gateway",
  "forceLoginGatewayUrl": "https://claude-gateway.example.com"
}
```

The URL key matters because the Cloud gateway screen has no field for an address. Lacking `forceLoginGatewayUrl`, the screen tells people to contact their IT administrator.